**Worked example: reviewing new public names in anthropic-sdk-typescript**

Suppose a pull request (PR) to the anthropics/anthropic-sdk-typescript repository adds hand-written public options and a string literal union. A reviewer following the repository's REVIEW.md takes these steps.

The first comparison is with the PR description. Any new public name, parameter or option that the description does not list is reported as Important. If the change breaks a rule in the repository's `CLAUDE.md`, the report quotes that rule, and if a behavior change persists with the PR's feature switched off, that is Important too.

Casing comes next. For PascalCase and camelCase, REVIEW.md gives these forms:

| Situation | Correct form |
|---|---|
| An initialism is in capitals | `APIKey`, `baseURL` |
| An initialism starts a camelCase name | `apiKey` |
| `Id` appears in an option or property | `userId` |
| A product name that isn't an initialism keeps its capitals | `GitLab` |

A word in the wrong case in a new hand-written public name, parameter or option is Important. The reviewer lets it pass when the name overrides or implements an existing one, or is the same option on another client.

One of the new options is an `AbortSignal`. A public parameter or option of that type has to be named `signal`, and any other name is reported.

That leaves the union. Each multi-word value in a hand-written string literal union should be `snake_case`. Before reporting a value, the reviewer checks three exceptions: `x-stainless-helper` tags, unions of method names, and names that an outside standard sets.